# A note to a new teammate about the last line of our triage prompt

You asked why the final step of our Claude Sonnet 5 triage prompt reads like a form. We borrowed it from an August 2026 Anthropic test that ran a 20-issue triage job under three final-answer instructions, with prompt caching on and three runs averaged per instruction. The cheapest was this:

```text
4. Finish with exactly one line in this form: DECISION | LABEL | REASON where DECISION is one of: triage-now, needs-info, close-duplicate; LABEL is one of: bug-confirmed, needs-more-info, duplicate-candidate, feature-request, upstream-issue, perf, ui-polish; REASON is one clause under 15 words. Output nothing after that line.
```

Two fields come from closed lists, the one free-text field has a word limit, and the closing sentence forbids trailing text.

The original instruction wanted two lines, a label and a summary of one or two sentences. Against it, the one-line form spent 39% fewer output tokens and 13% less money per run. A memo with six headed sections went the other way, with six times the output tokens of the two-line version and 2.8 times the cost of the single line.

You might suspect that `max_tokens`, the cap on response length, did the trimming. It didn't: the cap was 700 for both short formats and 3,000 for the memo, and no response reached it.

One caution for when you read our usage numbers. Output tokens include thinking tokens, so they can exceed what the visible line suggests. The test's requests had no thinking setting, Claude Sonnet 5 stayed at its default, and about half of the responses included thinking.